Gwen, the contracting agent at the health insurer Curative, handles redlines (a practice's proposed edits to a contract) in two steps during negotiations. It checks them against Curative's policy document, then writes Python to merge both sides' changes into a final document. The path from a practice's form submission to a signature can be as quick as an hour. Once the contract is signed, a separate credentialing agent checks the provider's licenses, and agents load the provider's data and contract so that claims can price against it.